**I've been tallying a session's usage by hand from my own logs because I assumed Claude Managed Agents doesn't report it. Was I wrong?**

Yes, the session object has it. Fetch the session by ID with the Python SDK's beta `retrieve` method, and the result carries a `usage` field next to a `status` field:

```python
session = client.beta.sessions.retrieve(session_id="sesn_011CZxAbc123Def456")
print(session.status, session.usage)
```

That call returns exactly one session. When you want to see which sessions exist, a different method lists them:

```python
sessions = client.beta.sessions.list()
```

Reach for `list` to browse sessions and for `retrieve` once you hold a specific `sesn_...` ID.